To confine the shell commands Claude Code runs without installing Docker, there is a built-in option that needs minimal setup on macOS and low setup on Linux and WSL2, though it does not support native Windows. It covers commands from the Bash, PowerShell, and Monitor tools, plus any child processes those commands start. MCP servers, hooks, and the built-in file tools keep running directly on your machine, outside its boundary. This option is called the sandboxed Bash tool.